**A "network policy" error on a network that blocks nothing**

In the old Claude Science desktop app on Linux, `Package downloads are being blocked by network policy` can show up with no network restriction involved. The cause is then socat: the sandbox uses it only from system folders like `/usr/bin`, and passes over copies from conda, pixi, a cluster module or the home folder, approved or not. Code that Claude runs can't reach the internet. Installing socat for the whole system, yourself or through a system administrator, fixes it. To confirm the cause, check the `claude-science serve` terminal or run:

```bash
claude-science logs
```

Look for a `[sandbox]` line saying `sandboxed commands run without network access`.